**Four callers, four answers about Enterprise Frontier Safeguards**

Each of these people wants Enterprise Frontier Safeguards (EFS), a beta offering, for their colleagues' use of Claude. The right starting point differs for each.

*Caller 1 works at a firm that uses Claude only in-house.* The internal-organization route, where a separate staff organization is linked to the one carrying customer traffic, is designed for companies that offer EFS to their own customers. With no customers being served Claude, this caller follows the ordinary EFS setup on Claude Platform.

*Caller 2 serves Claude to customers, but that traffic runs on another platform.* The first step is to check EFS availability. One restriction is worth knowing early: for a company holding a Business Associate Agreement (BAA) with Anthropic, EFS is not currently available on Amazon Bedrock or on Claude Models on Google Cloud (Google managed).

*Caller 3 administers the staff organization and nothing else, and the company's customers already have EFS.* That is not enough to create the link. Someone who is an admin of both organizations must do it, and after that the caller can set up EFS personally in the Claude Console.

*Caller 4 asks whether a BAA makes an exception for protected health information (PHI).* It does not. On Claude Platform, accepting the terms gives EFS access only to organizations that don't process PHI. If the company has both a BAA and Legacy Zero Data Retention (ZDR), it should use EFS in a new organization. It must not confirm that its current organization is free of PHI, whether in the Verification Portal or through its account team.